**The `--permission-mode plan` flag in Claude Code agent teams**

Starting the team lead with `--permission-mode plan` makes newly spawned teammates plan before they implement. In Claude Code agent teams, an experimental feature enabled by setting `CLAUDE_CODE_EXPERIMENTAL_AGENT_TEAMS=1`, the lead is the main session and teammates are separate Claude Code instances. A teammate that Claude spawns while the lead is in plan mode works in plan mode as well, until its plan is ready. This suits complex or risky tasks.

```bash
claude --permission-mode plan
```

Then ask for the teammate:

```text
Spawn an architect teammate to refactor the authentication module.
```